At a theatre ticketing startup, the deployment system hands each Go service its secrets through an in-house configuration library, and the environment variables stay empty. The service that drafts show descriptions with Claude therefore holds its API key as a value fetched at startup and needs a way to give it to the client.

The Claude API Go SDK accepts a key directly through `option.WithAPIKey`, from the package `"github.com/anthropics/anthropic-sdk-go/v2/option"`:

```go
client := anthropic.NewClient(
    option.WithAPIKey("your-api-key"),
)
```

In the real service, the fetched value takes the place of `"your-api-key"`, so nothing is hardcoded. This form is meant only for cases like this one, where a specific key must be injected. For local development, plain `anthropic.NewClient()` is preferred, since it resolves credentials from the environment.